**Making sure a Claude Code plugin works before it ships**

Three checks come before every release of a Claude Code plugin after the first: look at the version, run validation, and confirm the new version loads. The first release takes more work. The author settles on a name that will not change, picks a versioning approach, validates the plugin, installs it from a local marketplace (a JSON catalog of plugins), completes the user-visible metadata, and runs the eval suite when one exists. Together these six steps form the checklist for preparing a plugin for release.